If content is being cleared from a Claude API context differently than a developer expected, the configuration is the place to investigate. Thresholds form one part of it and a minimum-to-clear setting forms another, and the configuration as a whole governs what gets cleared. These settings belong to the advanced feature called Context Editing.